The competitive-brief skill in Anthropic's Marketing plugin defines what to record about a competitor's messaging and product. Its messaging analysis captures the primary tagline or headline, the core value proposition, 3-5 key messaging themes, tone and voice, and how the competitor describes the problem it solves. Its product positioning captures how the competitor categorizes its product, which features it emphasizes, its claimed differentiators and, if publicly available, its pricing approach.